Renaming a field in a ski-resort ticketing system touches both the site and the API, so its Go developer has been running two agent sessions and relaying notes between them by hand.

A single Claude Managed Agents session can mount several GitHub repositories. Each one is a session resource, and in the Go SDK the resource slice holds one `OfGitHubRepository` entry per repository:

```go
resources := []anthropic.BetaSessionNewParamsResourceUnion{
    {OfGitHubRepository: &anthropic.BetaManagedAgentsGitHubRepositoryResourceParams{
        URL:                "https://github.com/org/frontend",
        MountPath:          anthropic.String("/workspace/frontend"),
        AuthorizationToken: "ghp_your_github_token",
    }},
    {OfGitHubRepository: &anthropic.BetaManagedAgentsGitHubRepositoryResourceParams{
        URL:                "https://github.com/org/backend",
        MountPath:          anthropic.String("/workspace/backend"),
        AuthorizationToken: "ghp_your_github_token",
    }},
}
```

Every entry has its own `URL`, `MountPath` and `AuthorizationToken`. Here the two codebases land at `/workspace/frontend` and `/workspace/backend`. The slice is passed as `Resources` in `anthropic.BetaSessionNewParams` to the beta call `client.Beta.Sessions.New`, and one session then has both projects.